**Q: I'm curious what actually won over Jamf's engineers. Was there some moment when Claude Cowork started making sense to them?**

Nick Benyo, Software Engineer on Jamf's Enterprise AI and Automation team, told Anthropic that Claude Cowork clicked when "It stopped feeling like a chatbot and started feeling like a lightweight app framework." He pointed to three pieces. A Claude skill could show a visible checklist tracking progress through a multi-step process. The ask-question feature let that skill pause and wait for real input from a person. MCP integrations showed up "almost like a heads-up display." Benyo said each piece is useful alone, but together they give structure, interactivity and live context in one place.